**How to stop a work item gracefully with curl on the Claude API**

This procedure uses Stop Work, a beta endpoint of the Claude API. A work item is a unit of work in a self-hosted environment.

1. Collect the two identifiers. The URL has two string path parameters: `environment_id` for the environment and `work_id` for the work item. Store them in the shell variables `ENVIRONMENT_ID` and `WORK_ID`.

2. Put your API key in `ANTHROPIC_API_KEY`. The command below passes it as a bearer token in the `Authorization` header.

3. Choose the headers. Stop Work accepts three optional ones: `anthropic-version` (a string), `anthropic-beta` (an array of beta values) and `anthropic-workspace-id` (a string). The command below sets the version to `2026-10-21` and the beta to `managed-agents-2026-04-01`, and it leaves out the workspace header.

4. Send the request with an empty JSON object as the body:

```bash
curl https://api.anthropic.com/v1/environments/$ENVIRONMENT_ID/work/$WORK_ID/stop \
    -H 'Content-Type: application/json' \
    -H 'anthropic-version: 2026-10-21' \
    -H 'anthropic-beta: managed-agents-2026-04-01' \
    -H "Authorization: Bearer $ANTHROPIC_API_KEY" \
    -d '{}'
```

The empty body is what makes this stop a graceful one. Stop Work has a single body parameter, the optional boolean `force`, and its default is `false`. Because `-d '{}'` does not mention `force`, the default applies and the work item receives a graceful shutdown.

To stop the work item immediately instead, keep the URL and headers as they are and change the last line to `-d '{"force": true}'`. With `force` set to `true`, the graceful shutdown is skipped.